**Load threshold flags (MCP Inspector CLI)**

The threshold flags let an MCP Inspector load run gate a CI job with no summary parsing. A breach of any of them exits `10`, and the error envelope carries a `code`:

- `--load-max-error-rate <fraction>` (`0` to `1`): `load_error_rate_exceeded`
- `--load-max-p50 <ms>`: `load_p50_exceeded`
- `--load-max-p95 <ms>`: `load_p95_exceeded`
- `--load-max-p99 <ms>`: `load_p99_exceeded`
- `--load-min-throughput <n>`, judged on `okThroughput`: `load_throughput_below`

This run fails if more than 1% of calls fail or p99 is above 250 ms:

```bash
mcp-inspector --cli <server> --method tools/call --tool-name search \
  --tool-arg query=mcp --load --load-requests 1000 \
  --load-max-error-rate 0.01 --load-max-p99 250
```